**Who reads prior authorization notification letters**

Providers and members are the recipients of the letters that announce a prior authorization decision, and for that reason Claude is told to write them to a professional standard. Providers are the healthcare providers who submit the requests to the payer. The letter is saved as `outputs/notification_letter.txt` or as a `.pdf`. The instruction on professional quality is found in the Decision & Notification subskill of the Prior Authorization Review skill, a Claude Code skill that Anthropic hosts in the anthropics/healthcare repository on GitHub.